**Q: My manager wants to see how our Claude prompt changes played out over five hill-climb rounds. Is there one file I can open for her, or is it all JSON?**

There is one file, provided the full viewer is available. In the claude-api skill's `/claude-api hillclimb` workflow (iteratively improving an app against a fixed eval), the full viewer, `build-report.mjs`, writes a self-contained `report.html` into the flow directory, `.claude/hillclimb/<flow>/`.

The page holds four things: an exec-summary table, trend charts, a side-by-side transcript comparison, and the diffs for each round. The summary and charts cover the overview your manager wants, while the transcripts and diffs show what changed. The lite builder, `build-report-lite.mjs`, which is used when the full viewer isn't on disk, produces a smaller report.